**We already buy everything through our cloud provider. Is a Claude account the only way to use Claude Cowork?**

No, a Claude account is one of two routes. Claude Cowork can be used with a Claude account or with your own cloud provider. For the cloud route, Anthropic names three platforms through which you can access Claude: Amazon Bedrock, Gemini Enterprise Agent Platform and Microsoft Foundry. Anthropic describes this option under the heading "Runs where your data lives." If your organization uses one of those three platforms, you can reach Claude for Cowork through it instead of through a Claude account.